Environment variable credentials, in self-hosted Claude Managed Agents, let an agent's commands call a service without the real secret being in the sandbox. What the sandbox holds is only a placeholder. A component called the egress gateway puts the real value into the agent's requests, and that substitution is how secrets stay out of sandboxes.